A PHP developer for a wedding venue chain needs Claude usage for projects marked with one venue. She tried passing a flat array of venue name to value in her SDK call and wonders what shape the call really expects.

The Usage and Cost Analytics API takes a project tag filter in the `tags` parameter, with each key and its list of values nested one level down, under `claude_project`. In JSON, that is:

```json
{"claude_project": {"venue": ["Lakeside"]}}
```

Her PHP code names the nesting level `claudeProject`, as Java does. C# and Go use `Tags` and `ClaudeProject`, and the `ant` CLI uses `--tags`.

Although the filter looks like structured data, the SDK and the CLI put its keys and values in the URL, so `venue` and `Lakeside` can appear in request logs. Filtering by project tag is in beta under the header `analytics-usage-cost-2026-08-24`.